**Carrying tool search outcomes in input messages**

A tool search in Claude's beta Messages API ends in either a list of tools or an error. The list is the `tool_references` array of a `tool_search_tool_search_result`, made of tool reference blocks (type `tool_reference`, each with a `tool_name`). The error is a `tool_search_tool_result_error`, coded `execution_time_exceeded`, `too_many_requests`, `unavailable` or `invalid_tool_input`, with `error_message` optional. Either object fills the mandatory `content` field, beside a mandatory `tool_use_id` and optional `cache_control`, of a `tool_search_tool_result` block.